`dashboard:master` is the Zoom classic OAuth scope described as "View sub account's Dashboard data". In the classic-scopes reference of the partner-built Zoom plugin for Claude (GitHub repository anthropics/knowledge-work-plugins), its associated APIs match those of `dashboard:read:admin` with one exception. List meetings is listed under `dashboard:read:admin` and is absent from `dashboard:master`, although List webinars and Get meeting details appear under both.